**How does the Claude for Manufacturing quote-build skill know whether we've actually decided to bid? Does it go by the conversation?**

It goes by fields on the intake form, never by context. Claude is told to check `bid_decision_state` for the inquiry and `line_bid_decision` for each line. A value of `declined` blocks the inquiry, or just that line, which is then listed as not quoted by the estimator's decision; reopening it counts as a new decision. A value of `draft`, or a set `bid_decision_reset`, means no ruling covers it. In that state Claude quotes only if told to during the run, and it records on the quote that it proceeded on an unconfirmed recommendation.